**Reading topic, UUID and participant name from Zoom events**

A meeting's topic is read from `payload.object.topic` when `meeting.started` arrives. For `meeting.ended`, the field used is `payload.object.uuid`. The name of someone entering comes from `payload.object.participant.user_name` on `meeting.participant_joined`:

```javascript
client.on('meeting.participant_joined', (payload) => {
  console.log(`Participant joined: ${payload.object.participant.user_name}`);
});
```

Handlers for all three events are registered first, and `client.connect()` is called last. This pairing of events and fields comes from the usage example for `ZoomWebSocketClient` in `connection.md`, a reference of the Zoom plugin's websockets skill in Anthropic's knowledge-work-plugins repository.